**Turning an ID into a list of files to fetch**

After a claim, launch code for a Claude Managed Agents self-hosted sandbox (beta) knows which session it serves but not which inputs the session requires, because the work item lacks metadata. Three moves close the gap: pull the session ID from the claimed work item, request that session from the API, and read the `metadata` field that comes back, where references like a commit SHA were stored. The request in the middle is `GET /v1/sessions/{session_id}`.